**What path prefixes does this Claude Tag credential have now?**

*Changed `path_prefixes` on a Bundle credential. The feed shows a rule update but no paths. How do I see them?*

Read the credential. A change to `path_prefixes` alone records only `ccr_agent_proxy_rule_updated` in the Activity Feed, and no credential event or rule event holds the text of a path prefix. Comparing that event with the previous one for the same `rule_id` won't show what was reworded, while reading the credential gives the current text.

Read-only credentials are the exception: their paths appear only in claude.ai, so go there for those. If you're scripting this with the Claude Tag API, which is in beta and available only to Claude Enterprise organizations, expect it to come up short on paths for read-only credentials.